"Hard rule" labels the closing paragraph of both the Haiku coding block and the Opus checkpoint block, two system prompts Anthropic offers for the beta advisor tool. It instructs the executor, the model doing the task, to consult the stronger advisor model before first changing anything:

```text
Hard rule: your first write_file, edit_file, or state-changing bash call on a task must be preceded by an advisor call in the same or an earlier turn. Read-only orientation commands (ls, cat, grep, find) are not state-changing. This is a checkpoint, not a difficulty judgment. It applies to one-line edits too.
```

The Haiku block suits predominantly coding workloads, and the Opus block is not a default.